**Code review: a Python agent definition for Claude Managed Agents**

The change under review creates an agent, the reusable configuration that sessions run on in Claude Managed Agents (beta), using the Python SDK:

```python
agent = client.beta.agents.create(
    name="Coding Assistant",
    model="claude-opus-5-6",
    system="You are a helpful coding agent.",
    tools=[
        {"type": "agent_toolset_20260401"},
    ],
)
```

**Required fields: approved.** Both mandatory fields, `name` and `model`, are present. The call also uses `system` and `tools`. The remaining fields are `mcp_servers`, `skills`, `multiagent`, `description` and `metadata`. Consider adding a `description` of what the agent does, and use `metadata` if the team wants arbitrary key-value pairs for its own tracking.

**Permissions: please confirm.** The code configures no permission policy for `agent_toolset_20260401`, so the toolset's default policy, `always_allow`, applies. The create response shows it on the toolset entry:

```json
"default_config": {
  "permission_policy": { "type": "always_allow" }
}
```

If `always_allow` is not the intended policy, configure one.

**Ports to other languages: watch the spelling.** The author mentioned copying this definition to other SDKs, where field names vary. C# and Go capitalize them: `Name`, `Model`, `System`, `Tools`, `Skills`, `Multiagent`, `Description` and `Metadata`. Ruby writes `system` as `system_`. The field that Python calls `mcp_servers` has three other spellings: Java and PHP use `mcpServers`, C# uses `McpServers`, and Go uses `MCPServers`.